**If the claim chart is ambiguous, with no clear match, we can launch and sort out the details later, right?**

No. The `fto-triage` skill in the ip-legal plugin of Anthropic's claude-for-legal repository covers this case directly. When claim elements cut both ways, or when claim construction is dispositive (the infringement read turns on how a claim term is interpreted), the recommended step is a full freedom-to-operate study by registered patent counsel. The skill's wording is blunt: "Do not launch on this triage." An ambiguous chart is not a clearance, and the skill never concludes that a product is clear to launch in any scenario.